**Why `doc_*` tools stopped running in Claude Code**

Tools whose names follow the pattern `doc_*` do not run in Claude Code from version 2.1.359 (January 5, 2027) onward. They belong to the Documents plugin, which has been retired and lost its support in that release. Since Claude Code does not run these tools anymore, uninstalling the Documents plugin is fine.